To save a deployment step, a freelancer building a newsletter-assembly agent baked a credential into the Docker image and also left a copy in an `.env` file. Then the image was pushed to a registry that more people can read than he had realized.

That credential is the environment service key, `ANTHROPIC_ENVIRONMENT_KEY`, used by self-hosted sandboxes on Claude Managed Agents (beta). It authorizes a worker to poll the environment's work queue and to submit results back to sessions.

Suspected exposure calls for immediate rotation: revoke the key and generate a replacement. Revocation is validated on every request, so it takes effect on the worker's next call. The new key belongs in a secrets manager, out of both environment files and sandbox images. Workers that use Managed Agents through a cloud platform authenticate with that platform's credentials instead of this key.